A paralegal who keeps her team's deadline lists worries that early agency notices will end up mixed in with real shortfalls in company policy. The reg-feed-watcher skill, in the regulatory-legal plugin of Anthropic's claude-for-legal repository, keeps them apart.

When it finds an ANPR (Advance Notice of Proposed Rulemaking) or an RFI (Request for Information), it logs the comment deadline to `~/.claude/plugins/config/claude-for-legal/regulatory-legal/comment-tracker.yaml` with one of these markers:

```yaml
item_type: ANPR
```

```yaml
item_type: RFI
```

The marker lets the downstream tracker distinguish these entries from compliance gaps. They go to the comment tracker and not the gap tracker, because deciding whether to comment is not a compliance gap. The `gap-surfacer` skill uses the `comment-decision` `gap_type` for them, or declines to ingest them if the team routes such items separately.